A web page that Omar built cannot read his MCP server's JSON description from another origin, and he has been guessing at which response header is missing.

The MCP Inspector web client (2.21.0 onward) tests this in **Server Card Hosting Checks**. A Server Card is that static description of a remote MCP server. Omar opens the report with **Run hosting checks** in **Connection Info**, or **Check** in the card import dialog, and reads three cross-origin (CORS) groups:

- **CORS preflight** sends `OPTIONS` with an `Origin` and checks Status, `Allow-Origin`, `Allow-Methods` and `Allow-Headers`.
- **CORS on GET** sends `GET` with an `Origin` and checks `Allow-Origin`, plus `Expose-Headers` including `ETag`.
- **CORS (this browser)** makes a real `fetch` from the Inspector page to see whether the card is readable and whether the page can read its `ETag`.